To see what is being worked on right now for interactive user interfaces over the Model Context Protocol (MCP), open https://github.com/modelcontextprotocol/ext-apps/issues for issues and https://github.com/modelcontextprotocol/ext-apps/pulls for pull requests. Both belong to the modelcontextprotocol/ext-apps repository on GitHub. They serve as the work tracking for the MCP Apps Working Group, which oversees the MCP Apps extension.